Ads by Markifact is a Claude plugin whose marketplace listing describes three kinds of work. Markifact builds campaigns and ads. It manages budgets, bids, keywords and audiences. It also runs PPC and paid social reports and audits across the ad platforms it supports, which include Google Ads, Meta Ads and TikTok Ads. The listing adds one condition: "Every change waits for your approval."